**Decision guide: which event or pattern does your Claude Managed Agents session need?**

Claude Managed Agents (beta) sessions are driven by events you send. The right one depends on what the session is doing.

**The session is idle and you have more work.** Send a normal `user.message` to the session ID you stored. Sessions persist between interactions, and the conversation history stays until the session is deleted, so the agent can continue from earlier work.

**The agent is running in the wrong direction.** Send `user.interrupt` followed by a `user.message` with the new instruction. They can share one call, shown here in Python:

```python
client.beta.sessions.events.send(
    session.id,
    events=[
        {"type": "user.interrupt"},
        {"type": "user.message",
         "content": [{"type": "text", "text": "Instead, focus on fixing the bug in line 42."}]},
    ],
)
```

**You want to approve every pending tool call.** A simple Python loop over `client.beta.sessions.events.stream(session.id)` can do it. On a `session.status_idle` event with `stop_reason.type` of `requires_action`, send one confirmation per ID in `stop_reason.event_ids`, and exit on `end_turn`:

```python
for event_id in event.stop_reason.event_ids:
    client.beta.sessions.events.send(
        session.id,
        events=[{"type": "user.tool_confirmation", "tool_use_id": event_id, "result": "allow"}],
    )
```

Choose this only if the session has no custom tools and is not in a self-hosted sandbox.

**You run custom tools, which execute in your own system, in production.** A basic handwritten loop that branches on each `agent.custom_tool_use` event's `evaluated_permission` falls short. It ignores dropped streams and restarts, skips confirmations for built-in and MCP tools, and executes a tool whose call closed mid-approval. In Python, TypeScript or Go, consider the SDK's tool runners, which reconnect on your behalf.